Priya manages a small equity fund and has been paying for an outside research service for two years. A colleague mentioned that the provider now works inside Claude, and she wants to know where to find it and how to confirm she has the right listing.

The provider is BWG Global Research, and its plugin is listed in the Claude Marketplace on claude.com, at `https://claude.com/marketplace/plugins/bwg-global-research`. The listing carries the name BWG Global Research and the tagline "Primary Research & Data. Actionable Intelligence." Those two details let Priya check that she is on the correct page. An "Add to Claude" link on that listing, which opens in a new tab, is how the plugin is added to Claude.